**Q: My Claude Code plugin has a handful of bash scripts wired up as hooks, and I've got a free afternoon. Should I just swap all of them over to prompt hooks in one go?**

The plugin-dev toolkit's hook migration guide, part of its hook-development skill, advises against that. Its first tip is to start with one hook and not migrate everything at once. Pick a single command hook (one that runs a script), rewrite it as a prompt hook (one where an LLM evaluates natural language instructions), and then test thoroughly. The test the guide names is to verify that the prompt hook catches what the command hook caught. If your old script rejected commands containing `rm -rf`, for instance, confirm that the new prompt hook denies them as well.